**How many seconds is "Fast" for Claude Sonnet 5.6?**

*My manager wants a response time for our planning doc. Claude Sonnet 5.6 is labeled Fast. What number does that stand for?*

The label doesn't stand for a number. It is a comparative rating that places a model against the rest of the current Claude lineup: Claude Haiku 5.5 is Fastest, Claude Sonnet 5.6 is Fast, and Claude Opus 5.6 and Claude Fable 5.2 are Moderate.

Actual latency depends on three things in your own requests: the length of the prompt, the length of the output, and the thinking effort, the setting that steers how much the model thinks. To give your manager a figure, time representative requests at the effort level you plan to use.